**Q: I've assumed for a long time that `claude plugin marketplace update <name>` can refresh any marketplace Claude Code knows about. It refuses on the one our operator preloaded. Is that a bug?**

No, the refusal is intended behavior. The update command doesn't apply to every plugin marketplace (a catalog that Claude Code installs plugins from). When an operator pre-populates a marketplace through `CLAUDE_CODE_PLUGIN_SEED_DIR`, it becomes seed-managed, and Claude Code treats seed-managed marketplaces as read-only. An update would alter the marketplace, so `claude plugin marketplace update <name>` stops with `Marketplace '<name>' is seed-managed (<dir>)` and suggests asking your admin.

New content for that marketplace has to come from whoever maintains the seed image, so send your request to that person.